**Can I check how much my monthly API credits are worth and when they expire?**

Yes, both details are displayed in the Claude Console. Go to the Console organization linked to your Claude plan and open Settings > Billing. Every credit in that organization is listed there, including the monthly API credits offered for Claude Max, Ultra, and Team plans, and each one shows its amount and its expiry date. If the organization holds several credits, look at the date beside each of them to see when that particular credit runs out.